Retries and careful pacing are no longer enough for a bird-identification app whose field notes feature has outgrown its Claude API allowance; spring migration starts soon, and the monthly bill is nearing its ceiling too.

One button handles both needs. In the Claude Console, the Rate limits page (platform.claude.com/spending/rate-limits) has **Request tier increase**, used to ask for higher rate limits or a higher monthly spend cap. When the need is urgent, Anthropic support at support.claude.com can raise limits as well.

If the app ran on Claude Platform on AWS, the Rate limits page would show **Request higher limits** for rate limits and the spend cap instead. Using it requires the Admin role in the Claude Console together with two IAM actions: `ListAccountRateLimitIncreaseRequests` and `CreateAccountRateLimitIncreaseRequest`.